A forum for home brewers is meant for adults, yet posts mentioning middle school homework keep appearing. The developer copied a general-purpose set of moderation labels for Claude, covering things like hate and violent crime, and none of them describes a polite post written by a child.

The unsafe categories used for content moderation with Claude, meaning the kinds of content to flag, are not fixed. They can be customized to an application's specific needs. A site that wants to prevent minors from creating content could add "Underage Posting" to its categories. In Python, where the categories are a list of strings, that is one more entry:

```python
unsafe_categories = [
    "Hate",
    "Self-Harm",
    "Violent Crimes",
    "Underage Posting",
]
```

The forum's test examples should cover the new category too, with posts that should be flagged, posts that should not, and a few difficult cases.